**`partial_key_hint` in List API Keys (Claude API)**

`partial_key_hint` is a field of the API key object in the example response of the Claude API's List API Keys endpoint, `GET /v1/organizations/api_keys`. It holds an abbreviated form of the key, with the middle replaced by three dots. In that example response, this hint is the only place where the key value appears.

```json
"partial_key_hint": "sk-ant-api03-R2D...igAA"
```